Priya, a backend developer at a logistics firm, is planning a client library for an agent project on Amazon Bedrock. Before writing any code, she wants to know how the part of the API that holds what the agent remembers is organized.

That part is the Memory Stores API of Claude Managed Agents for Amazon Bedrock, which is in beta. Every path begins with `/anthropic/v1/memory_stores`, and the API covers three kinds of resource: memory stores, the memories inside a store, and memory versions. Memories and memory versions both sit beneath a store's ID:

```
/anthropic/v1/memory_stores
/anthropic/v1/memory_stores/{memory_store_id}/memories
/anthropic/v1/memory_stores/{memory_store_id}/memory_versions
```

Priya can therefore give her library three modules, one per resource. The modules for memories and memory versions both need a `memory_store_id` to build their paths.